`retry-after` is the response header that tells the Anthropic SDK how long to wait before each automatic retry of a `429` error from Claude fast mode (`speed: "fast"`). The SDK holds off for that delay and then resends. For fast mode rate limits the delay is typically short, because they use continuous token replenishment, and the request succeeds once capacity is available.